Two questions land in the inbox of an office manager at a small accounting practice. A bookkeeper who used to direct Claude from her phone while it worked on her desktop asks how to hold on to her history, and what she should use from now on.

The bookkeeper was using Dispatch, a limited beta feature associated with Claude Cowork that has been retired. One Claude support article addresses both questions: "What happened to Dispatch in Claude Cowork," at https://support.claude.com/en/articles/13947068. It explains how to keep Dispatch memory and chats, and it tells former Dispatch users where to work next.

The office manager can reply with that link plus one caution. Nothing in the bookkeeper's Dispatch memory or chats moves unless she chooses to move it, so keeping her history starts with her reading the article and acting on it.